Part 2 of the cold-start interview in Anthropic's employment-legal plugin (claude-for-legal repository), titled "The review triggers," begins by offering to build the user's positions, a step it says takes about 3-4 minutes. Doing so lets the review skills hiring-review, termination-review and policy-drafting work from the user's own stance and fallbacks instead of generic ones. The offer can be declined. A user who skips it still gets the review skills, which then use defaults and say so when they reach a position that has not been set.